The volunteer who runs a chess-commentary leaderboard wants to mark which old score columns can no longer be rerun, and since when. Three early columns are labeled `claude-2.0`, `claude-2.1` and `claude-3-sonnet-20240229`, and she assumes she needs three separate dates.

One pair of dates covers them all. On January 21, 2025, Anthropic announced the retirement of Claude 2, Claude 2.1 and Claude Sonnet 3, and the three models were retired together on July 21, 2025. A retired model is no longer available, and requests to it fail. On the Claude API, the Messages API returns a 404 `not_found_error`.

She can label all three columns "retired July 21, 2025". For fresh columns, the recommended replacements are `claude-opus-4-8` for the two Claude 2 models and `claude-sonnet-5-5` for Claude Sonnet 3. The dates apply to Anthropic-operated platforms.